Interlibrary loans take a while to confirm, so a library's chat helper tells Claude the lookup is still going and reports back later. The developer's code appends each event as its own entry: first the patron's newest question, then the loan confirmation. Each entry looks tidy, yet the request is rejected.

The helper uses async tools on the Claude Messages API. A call is first answered with a running result (a `tool_result` with `status: "running"`), and a late result for the same call follows in a later message. A late result has to come ahead of other content, and the Messages API merges consecutive `user` messages, so the pair is checked as one:

```text
user: text (patron's question)
user: tool_result (late result)   <- merged with the message above
```

The merged message starts with text, which returns the 400 error `` `tool_result` blocks must come before other content ``. Put the question after the result or drop it.